**Am I right that I can run tests and make small code edits inside the Claude Code desktop app now, without opening my editor?**

Yes. The April 2026 redesign of the Claude Code desktop app added an integrated terminal, which lets you run tests or builds alongside your session. It also added an in-app file editor, where you can open files, make spot edits directly and save the changes. Anthropic brought these commonly used tools into the app so that you can review, tweak and ship Claude's work without switching over to your own editor.